Phase 8 of `/plugin-dev:create-plugin`, in Anthropic's plugin-dev plugin, has Claude mark all todos complete and write a summary. The summary lists the plugin's name and purpose, the components created, key files and their purposes, and the total file count and structure. It also gives next steps: testing recommendations, publishing to the marketplace if desired, and iteration based on usage. Suggesting improvements, such as additional components, integration opportunities or testing strategies, is optional.